The test suite of a greeting card generator reads `ANTHROPIC_API_KEY` from the environment whenever it finds one. When the developer's coding agent runs those tests through a shell, they pick up the agent's own key.

The Python `run_bash` function in Anthropic's orchestration mode example for the Claude API removes both credential variables before a model-requested command starts. It also passes `--norc`, because `~/.bashrc` could export them again:

```python
without_keys = ["env", "-u", "ANTHROPIC_API_KEY", "-u", "ANTHROPIC_AUTH_TOKEN"]
proc = subprocess.run(
    [*without_keys, "bash", "--norc", "-c", command],
    cwd=WORK_DIR,
    capture_output=True,
    text=True,
    errors="replace",
    timeout=BASH_TIMEOUT_SECONDS,
)
```

`WORK_DIR` is the directory where commands run, and `BASH_TIMEOUT_SECONDS` is 60. With this call the tests no longer find either key in their environment. The step is narrow, though: it is not a sandbox, and the command keeps all the permissions of the process that launched the example.